**Q: New to Zoom development here. Before I even look at tokens, what does the Zoom plugin's React Native runbook want me to verify first?**

The opening check in the Meeting SDK React Native preflight runbook, from Claude's partner-built Zoom plugin, is about the integration surface, meaning which kind of Zoom integration you are actually building. Confirm that yours is a Meeting SDK embed path for React Native, and not only a `join_url` from the REST API.

The runbook adds a caution at this step. It classes Web, React Native and Electron as wrapper platforms and says they require extra runtime and bridge checks, so a React Native project should expect that additional verification.